**Worked Example: Following an Alert with the LogMeIn Resolve Connector**

This example follows a technician who uses the LogMeIn Resolve connector in Claude. Resolve is a remote monitoring and management (RMM) and unified endpoint management (UEM) platform, and each step draws on a use that the connector's marketplace listing describes.

**Step 1: Review the noise.** Many alerts are firing. The technician asks Claude to show them and looks for a pattern. The listing describes this use as cutting alert noise: review what is firing, spot the pattern, and acknowledge in bulk. The connector's tools include `acknowledge_alerts`.

**Step 2: Link an alert to its ticket.** The technician asks which ticket one alert produced. The listing names this kind of correlation as an example of where the connector is most valuable, the point where endpoint data meets everything around it. Helpdesk tools such as `get_helpdesk_ticket` and `get_helpdesk_ticket_history` are in the tool list.

**Step 3: Move the ticket forward.** According to the listing, the connector can read the queue, draft updates, and open tickets with the right service and priority already set. Read actions never change data, but creates, updates and session actions are the technician's to approve, so a new ticket or an update needs that approval. Throughout, the connector acts for the signed-in technician within that person's existing Resolve permissions.

**Step 4: Tell the team.** Resolve can be connected to a user's other tools. The listing's sample request reads: "Check this device's alert history in Resolve, then post a summary to our incident channel in Slack."